Claude Enterprise organizations are the only ones that can request reports by claude.ai project and project tag, a beta feature of the Usage and Cost Analytics API in which a tag is a label placed on a project. A Claude Console organization doesn't get these reports. It still uses the Usage and Cost Analytics API to break down cost, but the unit it breaks cost down by is the workspace.